Before any lessons on defining tools or implementing a client, Claude Academy's course on the Model Context Protocol (MCP) starts with a pair of opening lessons. One is titled "Introducing MCP" and the other "MCP clients". Together they make up the whole of the first part, named "Introduction", in the course "Introduction to Model Context Protocol".